**Q: When Claude reads through one user interview with Anthropic's synthesize-research skill, what is it told to pick out about the participant's experience?**

The skill, from Anthropic's product-management plugin, asks what the participant described doing, experiencing or feeling, and gives Claude three instructions for these observations. Claude should distinguish behaviors, meaning what participants do, from attitudes, meaning what they think or feel. It should note context: when, where, with whom and how often. It should also flag workarounds, which the synthesize-research skill calls "unmet needs in disguise." These instructions apply to each interview on its own, before the analysis that compares interviews with one another.